**Data handling for the text editor tool**

*What's the zero data retention and HIPAA status of Claude's text editor tool, and where does it actually run?*

On the Messages API endpoint `/v1/messages`, the text editor tool is eligible for zero data retention (ZDR). That eligibility has a condition: restrictions apply to Covered Models, so check whether the model you call falls in that category. The tool is also eligible for HIPAA readiness.

As for where it runs, it is a client-side tool, executed in your own environment. Claude issues commands such as `view`, `str_replace`, `create` and `insert`, and your application carries them out on the files and replies with a `tool_result`.